A newsroom fact-checking tool has toggles for "search the web" and "run code", and its developer wants to gray them out for models that can't do those things. The Claude Models API exposes this through `server_tools` in each model's `capabilities` object.

- `server_tools.web_search.supported` is `true` if the model accepts at least one version of the web search tool.
- `server_tools.code_execution.supported` works the same way for the code execution tool.
- `server_tools.supported` is `true` when at least one of those two tools is accepted.

The toggles should read the two specific flags, since the overall flag can be `true` with only one tool available. A `true` value also doesn't promise that every version of the tool works. Other server tools fall outside this capability, so a web fetch toggle can't be driven from `server_tools`.